Render nodes at an animation studio execute an agent's file and shell commands. To get them running quickly, a developer plans to copy the model provider's secret onto every node, reasoning that anything near the agent must talk to the model.

In self-hosted Claude Managed Agents, those nodes run workers: programs that poll your server for work and run the agent's shell and file tools in your sandboxes. A worker is an `ant beta:worker` command or an SDK worker. The credential that a polling worker holds is an environment key, which authenticates one environment's work queue and that environment's sessions. The admin CLI, `cma-server-admin`, creates environments and their environment keys.

Workers don't need the inference credential, since the server holds it and makes the model calls. The developer creates an environment for the render nodes, gives their workers its key, and leaves the provider's secret on the server.